**Q: I'm noting down endpoints for the Zoom Plugin for Claude. I assumed the Zoom Docs server lives on mcp-us.zoom.us like the meetings one. Correct?**

That assumption is mistaken, because the Docs connector uses a different host. In the partner-built Zoom Plugin from Anthropic's `knowledge-work-plugins` repository, the `zoom-docs-mcp` connector points to:

```
https://mcp.zoom.us/mcp/docs/streamable
```

The host is `mcp.zoom.us`, while the `zoom-mcp` and `zoom-whiteboard-mcp` connectors both use `mcp-us.zoom.us`. The `zoom-docs-mcp` connector is the bundled MCP server, a source of live tool access for Claude, that serves Zoom Docs creation, retrieval, and Markdown-based document workflows. It takes its bearer token from `ZOOM_DOCS_MCP_ACCESS_TOKEN`.